**Questions and answers: working with many Claude Code sessions**

**How can I organize sessions in VS Code?**
Claude Code 2.1.229 (August 12, 2026) added session groups to the VS Code sidebar. Right-click to create, rename or delete a group. Cmd/Ctrl-click or Shift-click lets you move several sessions at once.

**Can one session talk to another?**
Yes. Claude Code 2.1.232 (August 13, 2026) introduced `@` mentions of other Claude sessions by name in the prompt, after which Claude reaches that session directly with the `SendMessage` tool. A bare name that exactly matches one live session gets the message with no request to confirm with a ref.

**Can a session turn those messages away?**
The `/config` row "Messages from your other sessions" offers accept, hold or refuse for inbound cross-session messages. It was added in 2.1.232 together with a "Dialog expiry" row.

**How do I get a helper that already has the conversation?**
Use a fork. Subagent forking became the default in 2.1.232, and a subagent with `subagent_type: "fork"` inherits both the full conversation and the prompt cache. In interactive sessions, agent spawns other than teammates also began running in the background by default.

**What happens to Remote Control with two copies of Claude Code on one machine?**
Before 2.1.232, resuming a conversation could silently take Remote Control from the other copy that still had it. The release stopped that, and running `/remote-control` there moves it. It also made Remote Control keep reconnecting for about 30 minutes after a network blip.